A veteran incident responder named Hal distrusts AI tools that answer from general knowledge. When he investigates a tangled intrusion, he wants conclusions that rest on what his own environment recorded and on his company's rules, not on generic advice.

CrowdStrike Charlotte AI's Claude Marketplace listing speaks to this concern. It states: "Every answer stays grounded in your own telemetry, detections, and security policies." For Hal, that means the data from his environment, the detections raised there and the policies his organization has set. The listing also says that Charlotte AI, powered by Claude, brings advanced reasoning to complex investigations, "pairing autonomous intelligence with the battle-tested judgment of an experienced responder." These are claims made in the listing for CrowdStrike's agentic security analyst.